Debugging the sign-in callback on a laptop shouldn't put a production app into review, and with Claude's OAuth apps it doesn't. Register an address on `127.0.0.1`, `[::1]`, or `localhost`, and a live app accepts it with no DNS proof and no review. If Anthropic happens to be reviewing the app at that moment, the addition requires a homepage on a proven domain. These three hosts are the local exception in the domain rules for Sign in with Claude (beta).